Turning a newly created Sentry issue into a single Claude Managed Agents session can happen in two ways: through a signed webhook that Sentry posts to `/webhooks/sentry`, or by hand with `npm run fix -- <SHORT-ID>`. On the webhook route, `src/app.ts` verifies the HMAC signature and lets through nothing except `issue.created`. Both routes lead to the session that `src/fixer.ts` creates, one per issue. This design belongs to the Sentry autofix quickstart in anthropics/claude-quickstarts (folder `managed-agents/sentry-autofix`), a Hono-based Node server that stays running.